Before approving training time, an engineering manager at a small software agency wants to know how much code her two junior developers would write in an agent-building class, and what they would bring back to the team.

For Anthropic's workshop "How to ship and scale agents with Claude Managed Agents", the amount is six functions. Within those six, participants define an Agent, an Environment and a Session, which are the three core resources of Claude Managed Agents. They also stream events and wire up custom tools. The result is an incident-investigator agent.

On the second question, Anthropic says participants leave with three things: a running agent, the mental model for the server-side loop, and a roadmap to production features. She can put those three outcomes in the approval note as Anthropic's description of the on-demand session.